On Tuesday a solar installer added an environment for its quoting agent. On Friday it restored Monday's database backup, and now `helm upgrade` fails although the servers are ready.

In self-hosted Claude Managed Agents on Kubernetes, a Job runs after the servers start and checks each environment's key against the database. A key created after the backup isn't in the restored database, so the Job fails. To confirm, set `$server` to the server's Deployment name in a second terminal:

```bash
server=$(kubectl -n cma-server get deployment -l anthropic.com/role=server -o jsonpath='{.items[*].metadata.name}')
```

Run the server's `helm upgrade` again. While it waits, read the Job's log in the second terminal, taking the name from `environments` in the server values file:

```bash
kubectl -n cma-server logs job/$server-environment-<environment-name>
```

The line `Secret {namespace}/{name} records key {key}` confirms that the environment key needs replacing. Any other error needs its own fix.